**Questions and answers: administering a Claude API organization**

**Can I manage my organization from code?**
Yes. The Admin API, available since November 21, 2024, allows users to manage their organization's resources programmatically.

**Our company uses keys from more than one organization. How do I tell which one a request used?**
Read this response header:

```
anthropic-organization-id
```

Anthropic added it to all Claude API responses on February 10, 2025. Its value identifies the organization tied to the API key used in the request, so logging it links each call to an organization.

**Where can I see spending for each API key?**
Open the Claude Developer Console. As of December 4, 2024, the Usage and Cost pages offer grouping by API key. The API keys page also shows a **Cost** column.

**How do I spot keys that have gone quiet?**
The API keys page has a **Last used at** column. You can sort the page by that column or by any other.

**Is there a way to delete a batch in the Message Batches API?**
A delete endpoint was added on December 19, 2024 to the Message Batches API, the service for asynchronous processing of large message batches.

**Do Java and Go teams have official client libraries?**
Both do. Anthropic released Java and Go SDKs in alpha on December 17, 2024. The Java SDK went to beta on January 31, 2025 and had its first stable release on March 31, 2025. The Go SDK's first stable release came on May 22, 2025.